A log analysis agent has a very long history, and ever since a backup model took over one turn, it has been uploading everything on each request. The developer is happy with the backup model and wants small requests again.

With message threads on the Claude API (beta, header `message-threads-2026-08-12`), the server stores a conversation for one model and skips turns written through server-side fallback. The agent can move to the fallback model for good. Read the `model` value in the `fallback_message` entry of `usage.iterations`, then send the full conversation in a create request with that `model`, without `fallbacks`, and with the `server-side-fallback-2026-07-01` header kept. The API stores this thread at once, and it stays on that model.

Pick parameters that this model accepts. The fallback attempt might have run with settings other than the ones sent, so values copied from the first request might be rejected.